**Customer one-pager request to Claude**

A customer one-pager is a designed page that Claude makes from account facts with the internal numbers left out. The request names the reader, such as a CFO who has not attended your meetings. It lists the content: the outcome in the headline, results with numbers, a plan with dates and owners, the next step, and your contact details. It names the sources to credit at the foot of the page and asks Claude what to confirm before sending. It also explicitly excludes pipeline coverage, deal size, forecast category, discount limits, price and other customers' names.